Before a hackathon, a team planning an astronomy-club assistant checks two things: their TypeScript starter repo pins an old Anthropic package, and one member proposes running everything through Amazon Bedrock. The app has to browse, inspect, remove and fetch files stored with Claude.

Those four jobs belong to the Files API, which is out of beta. In the Claude API TypeScript SDK they all live on `client.files` and need no beta header, provided `@anthropic-ai/sdk` is at 0.119.0 or later, so the pinned version has to reach at least that release.

```typescript
const id = "file_011CNha8iCJcU1wXNR6q4V8w";

for await (const f of client.files.list()) console.log(f.id);
const meta = await client.files.retrieveMetadata(id);
const response = await client.files.download(id);
await client.files.delete(id);
```

The hosting proposal does not fit this design. The Files API is unavailable on Amazon Bedrock, and moving to Google Vertex AI would not help, because it is unavailable there too.